**Glossary for implementers of Claude's bash tool**

These terms describe the application side of `bash_20250124`, the Claude API tool through which Claude requests shell commands and your code executes them. The version needs no beta header.

**Persistent session.** One bash process kept alive across tool calls. Environment variables and the working directory carry over between commands. After `cd /tmp` and `echo 'Hello' > test.txt`, a later `cat test.txt` locates the file, since the shell has not left `/tmp`.

**Sentinel line.** A unique line that the session prints after each command to mark where that command's output ends.

**Hung command.** A command that never finishes, such as one waiting for input. Its sentinel is never printed, so the session stays blocked forever.

**Deadline.** The time limit that every command should receive. Once it passes, the application stops the shell together with whatever the command launched, and then restarts the session.

**Process group.** The shell plus every process the command started. A Python session class that launches bash with `start_new_session=True` gives it a group of its own, which these two lines terminate and replace:

```python
os.killpg(session.process.pid, signal.SIGKILL)
session.restart()
```

Here `session.process` is the bash subprocess. The first call ends the hung command and everything it started, and the second brings up a replacement session immediately afterward.

**Error result.** The way an application tells Claude that a command failed or that the session broke. It is a `tool_result` block holding the `tool_use_id` of the call, a description of what occurred in `content`, and `"is_error": true`, which marks the tool call as failed.